Reading a field that the Anthropic Ruby SDK doesn't know about is done with brackets: `obj[:prop]` reaches every field on a parameter or response object, unknown ones included. For known fields, pattern matching such as `obj => {prop: prop}` pulls the value into a variable. These abilities come from the shared parent class, `Anthropic::Internal::Type::BaseModel`.

```ruby
anthropic = Anthropic::Client.new
message = anthropic.messages.create(
  max_tokens: 1024,
  messages: [{role: "user", content: "Hello, Claude"}],
  model: :"claude-opus-5-6"
)
puts(message[:my_undocumented_property])
```